**Q: I've run a lot of Claude Code sessions and I'm now setting up a project. Where do I put the brief that every thread should start with?**

That's what project instructions are for. In Claude Code Projects (public beta), project instructions are text sent to each new thread, the session Claude starts for a task, and to Claude in the project conversation. They act as the brief every new thread starts from.

You have two ways to set them. Click the gear in the project header to open **Project settings**, then go to **General > Project instructions** and write them there. Or ask Claude to change the instructions for you. A rule you state once this way, such as which branch to target, reaches every new thread.